**Trying experimental API features in a code-review bot**

A pull-request review bot runs on Claude through Amazon Bedrock, and its maintainer keeps a list of new models and experimental features she wants to test as soon as they appear. On Bedrock, feature availability follows the Amazon Bedrock release schedule.

Claude Platform on AWS changes that timing. It is the Anthropic-operated platform, reached through an AWS account, and it typically offers new models and features the same day as the Claude API. It also opens more Claude API beta features, which a request turns on through the `anthropic-beta` header.

Both gains have limits. Same-day access is typical, not guaranteed, and Claude Platform on AWS has documented feature limitations that apply to new features and betas alike. She should check each item on her list against those limitations before planning the migration around it.